**Q: I already know which page I want Claude to read, so searching seems roundabout. A colleague told me Anthropic added a way to have Claude pull in a specific URL through the API. Is she remembering correctly?**

She is. The feature is the web fetch tool. Anthropic announced it in an update dated September 10, 2025, added to its May 7, 2025 announcement of web search on the Anthropic API. The update reads: "You can now add the web fetch tool to your requests and Claude will fetch and analyze content from any webpage URL." Where the web search tool has Claude generate a search query and retrieve results, web fetch works from a webpage URL.